When an agent running the claude-api skill's latency workflow asks which measured result to apply, the person answering can write a reply of their own instead of picking a listed choice. The agent does nothing to provide this, and it should not add an "Other" option by hand. The free-text option is appended automatically by `AskUserQuestion`, the tool that presents the question and its options, in sessions where that tool is available.